**Twelve Data's Claude connector has an ETF tool but nothing for mutual funds, right?**

It has tools named for both. The Twelve Data connector for Claude includes `get_etf_data` for exchange-traded funds and `get_mutual_fund_data` for mutual funds, along with a reference tool, `get_reference_data`. Two further tools on the list are `auth_status` and `get_api_usage`. These five belong to a set of 24 tools shown on the connector's Claude marketplace listing. Mutual funds are easy to overlook there, since the listing's summary names stocks, forex, crypto and ETFs, and mutual funds appear only through the tool name `get_mutual_fund_data`.